**Claude Design exports and connectors**

Claude Design offers two ways to move work off its canvas. It exports to three formats: PDF, PowerPoint, and HTML. It can also send work to other apps through connectors, which are links between Claude Design and tools that people already use. Anthropic's list of connectors includes Adobe, Base44, Canva, Gamma, Lovable, Miro, Replit, Vercel, and Wix.